Some Claude Code plugin dependencies have to be installed by the user before the plugin that relies on them. Two cases require this order. In the first, Claude Code won't install the dependency itself because it has a `command` source. In the second, the dependency's marketplace entry sets a helper that Claude Code never runs for a dependency, namely `headersHelper`.